"I can't find the delete option anywhere," says Priya, an office manager. Months ago she shelved a Claude workspace for an office move, and now she wants it gone for good, but its menu offers no way to remove it.

The workspace is an archived classic project, and Claude does not allow archived projects to be deleted. The delete option appears only after the project is unarchived. Priya goes to the archived projects tab on the Projects page, finds the project, clicks the three dots ("..." button) in the upper right corner, and selects "Unarchive." With the project active again, she opens its three-dot menu, selects "Delete," and clicks "Yes, delete" in the pop-up. That last step is permanent: the project, its chats, files and instructions cannot be restored.